The package `@anthropic-ai/sdk` supplies the session tool runner for Claude Managed Agents (beta), the TypeScript helper `client.beta.sessions.events.toolRunner` that executes allowed custom tool calls on your behalf. Its version matters for safety: an older runner can run a custom tool call that was denied. Use the latest SDK whenever the runner executes your tools. The package is installed with npm:

```bash
npm install @anthropic-ai/sdk
```